`lspRecommendationDisabled` and `lspRecommendationIgnoredCount` are keys in `~/.claude.json`, Claude Code's own configuration file. Removing them turns the **LSP plugin recommendation** dialog back on, so that Claude Code again offers code intelligence plugins for language servers on your `PATH`. The fix is the same in both cases where the dialog has stopped: you chose **Disable all LSP recommendations**, or you ignored the dialog five times.